`/privacy-legal:cold-start-interview` is the command that starts the setup interview of the privacy-legal plugin in Anthropic's claude-for-legal repository. Two of its arguments change what it does: `--redo` re-runs the interview, and `--check-integrations` re-probes integrations only. The plain command and the integrations check look like this:

```
/privacy-legal:cold-start-interview
```

```
/privacy-legal:cold-start-interview --check-integrations
```